Someone who brings a Zoom app idea to the Zoom Plugin (from the anthropics/knowledge-work-plugins repository) without yet knowing which workflow applies needs to be routed to one. Of the plugin's eight primary entry skills, a single one is designated the default entry point for that routing, and it is the skill defined in `skills/start/SKILL.md`.